Before reorganizing his laptop, a graduate student on Claude Max plans to delete the PDFs he uploaded to Claude, assuming he can pull them back out of his account later along with his chats.

He should keep those PDFs. A Claude data export is the right tool for a copy of his account, but it does not include the original files a user uploaded. It contains conversation data, the user data for the account, and any voice recordings he has shared with Anthropic. Saved monthly recaps are in it too, with some exceptions. One more gap matters if he uses Claude's Personal Finance feature: the saved Personal Finance dashboard is not yet part of data exports. The export will preserve his chats, while the uploaded PDFs need to stay on his own drive.